**Whose credential the Claude Tag Linear connector uses**

Claude Tag's Linear connector authenticates to Linear with a credential that belongs to Claude. It does not borrow the credential of a person, such as the member who asked for a ticket in a thread. An admin supplies Claude's credential, a Linear API key, when adding the connector, and Claude connects with that key to file tickets and post status updates.